**An Agent Skill that fails to trigger**

Sometimes a request in Claude Code should activate a skill, yet the skill stays unused. Claude judges a skill's relevance from the wording its author wrote about it, so a remedy worth trying is to bring that wording closer to the way you really ask. In practice this means editing the `description` field in the SKILL.md frontmatter and including further keywords taken from your own typical phrasing of the request.